Dreaming is a batch job for Claude Managed Agents. It reads an existing memory store, which is the persistent store an agent uses across sessions, together with past session transcripts. It runs a model over that material and writes distilled memories into a new memory store. The "Agents that remember" workshop (Code with Claude 2026, Workshop W3) describes the effect as turning raw conversation history into structured recall, so that the agent improves from its own transcripts. The workshop required participants' organizations to be opted into a research preview.